A consultant's Python cleanup job calls delete on every Skill tagged as stale in his own records. He has treated a refusal as a safety net, because any Skill that still had versions used to survive the run.

That net disappeared in version 1.2.0 (2026-08-27) of the Anthropic Python SDK. `client.beta.skills.delete()` changed to delete a Skill together with all of its versions. Previously, the call was refused while any version existed. On 1.2.0 or later, his job must decide for itself which Skills to keep before it calls the method. A job that really intends to remove a Skill no longer has to clear the versions first.

The return type changed too, from `SkillDeleteResponse` to `BetaDeletedSkill`, so his annotations need the new name:

```python
from anthropic.types.beta import BetaDeletedSkill
```